**Telling which batch result belongs to which question**

To connect an answer from Anthropic's Message Batches API with the question that produced it, give every request a distinct label and read that label on the result. In Python, the Claude Cookbook's tutorial of October 8, 2024 numbers its questions with `enumerate(questions)` inside a list comprehension and formats each label as `f"question-{i}"`. The label goes in the request's `custom_id` field and returns as `result.custom_id` once the batch has ended.

```python
import anthropic

client = anthropic.Anthropic()
questions = ["What is a pick and roll in basketball?", "Why do leaves change color in autumn?"]
batch_requests = [
    {
        "custom_id": f"question-{i}",
        "params": {
            "model": "claude-sonnet-5-5",
            "max_tokens": 1024,
            "messages": [{"role": "user", "content": question}],
        },
    }
    for i, question in enumerate(questions)
]
response = client.beta.messages.batches.create(requests=batch_requests)

# after processing_status is "ended":
for result in client.beta.messages.batches.results(response.id):
    print(result.custom_id)
```